`agentCoreRoleName` is a CDK parameter in the archived riv2025-long-horizon-coding-agent-demo, passed like this:

```bash
cdk deploy -c agentCoreRoleName=...
```

Its value must match the container's execution role, `claude-code-agentcore-role`, and not the `AmazonBedrockAgentCoreSDKRuntime-*` role. With the wrong name, the Secrets Manager, SSM and CloudWatch policies attach to the wrong role, and the container crashes silently, leaving no logs after handler init. The Makefile's `deploy-infra` target now passes the correct defaults automatically.